**`workflow_run_id`**

`workflow_run_id` identifies a workflow run, one execution of an agent-written multi-agent program in Claude Managed Agents (beta). Values have the form `wrun_…`, and every `workflow_run.*` event includes the field. SDK names differ: `workflowRunId` in Java, `workflowRunID` in PHP, and `WorkflowRunID` in C# and Go. The field is `null` in only one case, a `workflow_run.error` event when no run was created. That empty value is `None` in Python and Rust, `nil` in Ruby, `Optional.empty()` in Java, and `""` in Go.